MCP 2.0 is supported by Claude, according to Anthropic's changelog entry on the Claude directory submission portal. The entry names two extensions as part of that support: MCP Apps and Enterprise Managed Auth. The same entry announces that developers on paid Claude plans can submit plugins by pointing the portal at a remote MCP server or by submitting a GitHub repo that bundles MCP servers and skills.